**Q: A website I use has an option to log in with my Claude account. Is that a real thing, or should I be suspicious?**

Claude does offer this. The feature is signing in to other apps with Claude, and it lets you use your Claude account to sign in to another app. It is currently in beta. The app gets an ID and information about when and how you last logged in to Claude, plus your name and email address if it asks for them. On Team plans, users can sign in on the app's site. Enterprise plans carry a restriction: users can't sign up for an app while they connect it to Claude.